The `oss-review` skill in Anthropic's `ip-legal` plugin (claude-for-legal repository) can review outbound code, meaning code that a team is preparing to open-source. For that kind of review it tells Claude to check that the outbound license the team has chosen is compatible with every embedded dependency. The check covers each dependency embedded in the code, not a sample of them.